Citations, the Anthropic API feature announced on June 23, 2025, prepares source documents by chunking them, that is, splitting them into pieces. When the feature is enabled, the API takes the user's PDF documents and plain text files and chunks them into sentences. Those sentences are passed to the model together with user-provided context and the user's query. As an alternative, users can provide their own chunks for the source documents.